A contractor has inherited a website where online meetings are supposed to open inside the page, and they don't. Before she spends a day stepping through code, she wants a short list of things to rule out.

The partner-built Zoom plugin for Claude, in the anthropics/knowledge-work-plugins GitHub repository, includes such a list: the Meeting SDK Web 5-Minute Preflight Runbook. It lives at `partner-built/zoom-plugin/skills/meeting-sdk/web/RUNBOOK.md`, and its instruction is "Use this before deep debugging." It covers Zoom Meeting SDK integrations on the Web.

The runbook describes itself as an operational convention that is recommended, and it is not a required skill file. The entrypoint for the skill is `SKILL.md`. The contractor can run through `RUNBOOK.md` as a first pass, knowing that the skill itself starts from `SKILL.md`.